# The three server primitives of the Model Context Protocol

The Model Context Protocol (MCP) is an open standard, and in version 2026-07-28 of its specification, servers supply the fundamental building blocks for adding context to language models. These building blocks are called primitives. They enable rich interactions among three parties: clients, servers, and language models.

An MCP server has three primitives to work with.

**Prompts** are templates or instructions, defined ahead of time, that guide interactions with a language model.

**Resources** are structured data or content. Their purpose is to give the model additional context.

**Tools** are executable functions. Through them a model can perform actions or retrieve information.

The definitions say what each primitive is, and a second question says how they relate: who controls each one? MCP summarizes the answer as a control hierarchy with one controlling party per primitive. Prompts are user-controlled, Resources are application-controlled, and Tools are model-controlled.

The same hierarchy can be read starting from the party instead of the primitive. The user is in charge of Prompts. The application is in charge of Resources. The model is in charge of Tools.

A student of the protocol should be able to give both halves for each primitive. A Prompt is a pre-defined template or instruction under the user's control. A Resource is contextual data or content under the application's control. A Tool is a function that can be executed, and it is under the model's control.